**`mcpServerStatus()` and `get_mcp_status()` after a server has connected**

`mcpServerStatus()` in the TypeScript Claude Agent SDK and `ClaudeSDKClient.get_mcp_status()` in the Python SDK report the current status of MCP (Model Context Protocol) servers, and the answer can differ from an earlier one. A remote server that reported `"connected"` doesn't necessarily stay that way. While reconnecting to it, Claude Code moves the server back to `"pending"`. Either call can then return `"pending"` for a server seen as connected before, even though the configuration hasn't changed.